Anyone wondering whether Apple Inc. stands behind the Claude marketplace extension that lets Claude list, read, add and update notes in the macOS Notes app will find a disclaimer in its entry on claude.com. The entry rules out both an affiliation with Apple Inc. and an endorsement by it. That disclaimer applies to the extension called Read and Write Apple Notes.